**Q: How do I revoke someone's ability to run smart reports in Claude Enterprise?**

For a delegate (a person given access to run reports on selected groups, departments, or cost centers without being an admin), open **Analytics > Smart reports**, click **Manage access**, and click the "✕" (**Remove**) button on that person's row. The removal takes effect right away, and a confirmation tells you they can no longer run reports. If your organization also uses the **Smart Reports delegates** group for something other than the automatic role, take the person out of that group in **Organization settings > Groups** as well. Admins and owners can always run reports.